A recipe app's requests now succeed on Claude Fable 5.2, but its settings, spending forecast and prompts all date from Claude Opus 5. Tuning work remains.

First comes the effort sweep: running the app's own evals at different levels of the effort parameter, which controls how deeply the model thinks. Claude Fable 5.2 supports all five levels and defaults to `high`.

Next, cost and latency need new baselines. Claude Fable 5.2 costs $8 USD per million input tokens and $40 USD per million output tokens, against $5 USD and $25 USD for Claude Opus 5. If the app keeps fast mode (`speed: "fast"`), it measures against fast mode prices.

Last, the team reviews the system prompts, skills and other instructions carried over, since they were designed for an earlier model.